# Choosing how to mention Claude in a product built on Claude Managed Agents

Partners who integrate Claude Managed Agents (beta) make one decision before picking any label: whether to mention Claude at all. Claude branding is optional, and a product can ship without it. Once a product does refer to Claude, Anthropic's branding guidelines govern the wording. The questions below lead to an allowed form.

**Is the label an option in a dropdown menu?** Write "Claude Agent". It is an allowed name, and it is the one Anthropic prefers for dropdowns.

**Does the surrounding menu already carry the label "Agents"?** In that setting the single word "Claude" is allowed. The permission comes with that condition: the entry sits within a menu labeled "Agents".

**Does your agent already have a name?** Keep it and use the pattern "{YourAgentName} Powered by Claude". A partner whose agent is called Harbor would write "Harbor Powered by Claude".

The same guide in table form:

| Situation | Label |
| --- | --- |
| No wish to reference Claude | None needed |
| Dropdown entry | "Claude Agent" (preferred) |
| Entry under a menu labeled "Agents" | "Claude" is allowed |
| Existing agent name | "{YourAgentName} Powered by Claude" |

When a placement does not match any row and you are unsure whether it complies, ask the Anthropic sales team, which handles branding compliance questions for Managed Agents. The contact page is https://www.anthropic.com/contact-sales.